"Does it only do crude, or can I get heating and transport fuels too?" asks a purchasing officer at a greenhouse business. Her costs depend on natural gas for heat and diesel for delivery vans, and a feed limited to crude oil would be of little use to her.

The OilPriceAPI plugin in the Claude marketplace covers more than crude. According to its listing, this MCP server, which supplies tools to Claude, provides live spot prices for Brent, WTI, natural gas, diesel, gasoline and 70+ commodities. A spot price is the current price for immediate delivery. Both of her fuels are named outright, alongside the two crude prices, Brent and WTI. One condition applies: the demo mode without an API key has a limited commodity set, and the listing says a free key from oilpriceapi.com unlocks everything.